A support lead named Tomás has to explain to new colleagues what happens between typing "Any weather alerts in Texas?" into Claude for Desktop and seeing an answer built on live data. He wants the steps in order.

The mechanism is tool calling through the Model Context Protocol (MCP). Claude for Desktop is the MCP host, and an MCP server supplies tools, which are functions the model can call with user approval. One question passes through six steps:

1. The client forwards the user's question to Claude.
2. Claude examines the tools on offer and picks one or more.
3. The client runs the selected tool or tools through the MCP server.
4. The tool results go back to Claude.
5. Claude writes a reply in natural language.
6. The user sees that reply.